A site reliability engineer sets a calendar alarm for the day an old Model Context Protocol (MCP) feature reaches the end of its notice period. She expects the feature to vanish from the specification that morning.

SEP-2596, the MCP feature lifecycle and deprecation policy created 2026-04-17, works differently. Removing a Deprecated feature is a deliberate decision that Core Maintainers take during release preparation, after the minimum window has elapsed. No timer triggers it. Before removal they must confirm that the migration target named in the deprecation proposal, if any, is still Active. The design mirrors tier advancement in SEP-1730, the SDK Tiering System, where advancement is likewise a maintainer decision.

Her alarm marks only the earliest possible removal. The actual event shows up as an entry under the "Removed" heading in the changelog of the revision that drops the feature.